**Delivering a prompted secret to a chat bridge server in Claude Code**

A plugin's Telegram MCP server expects its token in the `BOT_TOKEN` environment variable, and the user should supply it at a prompt. The server definition in `plugin.json` points that variable at a saved option:

```json
"mcpServers": {
  "telegram": {
    "command": "node",
    "args": ["${CLAUDE_PLUGIN_ROOT}/server.js"],
    "env": { "BOT_TOKEN": "${user_config.bot_token}" }
  }
}
```

The option itself is declared as a sensitive string on the message channel whose `server` matches the key `telegram`, inside the manifest's `channels` array:

```json
"channels": [
  {
    "server": "telegram",
    "displayName": "Telegram",
    "userConfig": {
      "bot_token": {
        "type": "string",
        "title": "Bot token",
        "description": "Telegram bot token",
        "sensitive": true
      }
    }
  }
]
```